Send first, listen second: that sequence loses events in Claude Managed Agents. A session's SSE (server-sent events) stream carries nothing from before the moment it was opened, so a program that posts "Review the auth module" and subscribes afterward never receives whatever occurred in the interval. Reversing the two steps fixes the problem. With the Anthropic Go SDK, `StreamEvents` is called ahead of `Send`, both on `client.Beta.Sessions.Events` in the beta namespace. This ordering goes by the name "stream-first".